**Making an agent team aware of time**

To get a lead agent and its parallel helpers to pace themselves, give them a single team-wide clock and put its reading in front of each agent ahead of every API call. After that, add either one prompt sentence of urgency (latency pressure) or a target number beside the elapsed seconds (a latency budget). This mechanism, built for `claude-fable-5-1` with only the Messages API and Python 3.11 or newer, is the subject of the Claude Cookbook notebook "Multi-agent teams under latency pressure and budgets" from September 18, 2026. Expect the effect to vary on Claude Opus 5 and earlier, where testing is incomplete.